**Prerequisites for `/claude-api managed-agents-secure`?**

There are two. This subcommand of the `claude-api` skill bundled with Claude Code checks an agent in Claude Managed Agents (beta) against the "Secure your Managed Agents deployment" guide, and it gets the agent's details through the `ant` CLI. Configure that CLI beforehand for the workspace that holds the agent, following the CLI quickstart. The second requirement is an up-to-date Claude Code, which you can get by running:

```bash
claude update
```

With both in place, invoke the subcommand and give it the agent's ID, either on the same line or when the skill asks.